**Q: I passed several settings to Claude Code through `applyFlagSettings()` and one had a bad value. The valid ones still took effect, right?**

No. When a request to `applyFlagSettings()` contains invalid settings, Claude Code applies nothing from that request, including the settings that were valid. Whatever was in force before the call stays in force. The error spells this out:

```
apply_flag_settings: nothing in this request was applied and earlier settings stay in force. Fix or remove these invalid settings and send it again
```

To recover, correct the invalid settings or take them out, then send the request again. Keep the valid settings in the new request, since the rejected one didn't apply them either.